**Handling time zones on different warehouses**

Converting a timestamp's time zone is done with `CONVERT_TZ()` in MySQL and with `AT TIME ZONE 'UTC'` in PostgreSQL/Redshift. In Snowflake the distinction is carried by the type: `TIMESTAMP_TZ` has a timezone and `TIMESTAMP_NTZ` has none. BigQuery times are in UTC by default, and `TIMESTAMP_TRUNC()` is the timestamp function noted for it. This guidance is written in `references/sql-dialects.md`, which Claude draws on through the data-context-extractor skill in the data plugin of Anthropic's knowledge-work-plugins GitHub repository.